**`onMeetingStatus` in Zoom Client View**

`onMeetingStatus` is the event that the Client View of the Zoom Meeting SDK for Web uses to report connection changes, and an app subscribes through `ZoomMtg.inMeetingServiceListener`. The value of `data.status` is 1 for connecting, 2 for connected, 3 for disconnected and 4 for reconnecting. In the example from the Zoom plugin in Anthropic's knowledge-work-plugins repository, a disconnect logs `data.errorCode`:

```javascript
ZoomMtg.inMeetingServiceListener('onMeetingStatus', (data) => {
  // status: 1=connecting, 2=connected, 3=disconnected, 4=reconnecting
  if (data.status === 3) {
    console.error('Disconnected:', data.errorCode);
  }
});
```